**The audit trail shows a response but no earlier reads**

Suppose an administrator on Claude Models on Google Cloud (Anthropic managed) finds an audit entry for a Safety Case response, yet nothing about the case being listed or opened beforehand. The two kinds of call go to different logs. All four compliance read routes are recorded in Data Access logs, and these are disabled by default. The response, sent with `POST /v1/compliance/review/cases/{id}/respond`, lands in Admin Activity audit logs instead. Capturing the reads requires turning on Data Access logs.